Someone filling in a form in Camille's editor plugin has typed two letters, `py`, into the programming-language box. The plugin is a Model Context Protocol (MCP) client, and Camille wants to pass those letters to the server so that it can suggest matches.

She sends a `completion/complete` request, the MCP method for asking a server for completion options. In schema version 2026-07-28, the typed text travels in the required `argument` parameter, an object with two required strings. `name` is the name of the argument, and `value` is the value to use for completion matching:

```json
{
  "name": "language",
  "value": "py"
}
```

Neither string can be omitted. The `argument` object sits inside `params` beside the other required parameters, `_meta` and `ref`, where `ref` points to a prompt or a resource template.